**Q: How do I see whether my MCP servers are up in Claude Code? And is "Failed to connect" the same as "Connection error"?**

Run this in your terminal:

```bash
claude mcp list
```

Each Model Context Protocol (MCP) server you've configured appears with a status indicator. `✔ Connected` is the one you want: the server is ready to use.

The two failure statuses describe different outcomes. `✘ Failed to connect` means the server didn't respond. `✘ Connection error` means the attempt to connect threw an error. These three aren't the full set, since the list can also report a failed tools fetch, a need for authentication, pending approval, a server disabled for the project, or a block by enterprise managed policy.